**We build on AWS and Google Cloud, and I heard Claude Managed Agents only works through Anthropic's direct API. True?**

No, it's offered more widely than that. Claude Managed Agents is available on four platforms: the Claude API, Amazon Bedrock, Claude Platform on AWS, and Claude Models on Google Cloud (Anthropic managed). Amazon Bedrock and Claude Platform on AWS are separate offerings, which gives AWS users two routes.

The status is beta on every one of the four, and the feature's beta header is:

```
managed-agents-2026-04-01
```

Behavior isn't identical everywhere. On Amazon Bedrock, AWS operates the service and setup follows AWS's documentation, while Anthropic operates it on Claude Platform on AWS and on Claude Models on Google Cloud (Anthropic managed).